A recipe-lookup tool that Tomás wrote works for short answers, but the host app breaks whenever a reply is large. He recently switched his JSON output to an indented, multi-line format because it was easier to read while debugging.

That formatting change is the cause. His tool is a Model Context Protocol (MCP) server using the stdio transport, where the client runs the server as a subprocess and exchanges JSON-RPC over standard streams. In specification version 2026-07-28, newlines are the delimiter between messages, so a message MUST NOT contain embedded newlines. Indented JSON spreads one message across many lines and breaks the framing.

Tomás should serialize every message compactly onto one line and end it with a newline. Each line holds exactly one message, and a message is a single JSON-RPC request, a single notification, or a single response.